**New to this. What's a "system card", and is it the same as a system prompt? I saw both mentioned for Sonnet 5.6.**

They are different things. The system card for Claude Sonnet 5.6 is a document from Anthropic that covers the model's safety evaluations and deployment decisions. It is published at https://www.anthropic.com/document/claude-opus-5-6-sonnet-5-6-system-card. The address mentions Opus 5.6 as well, but it is the right link for Sonnet 5.6.

The system prompt you saw is the text that Claude Sonnet 5.6 uses on claude.ai and the Claude apps, and it has its own page in the system prompts release notes. Open the system card when your question is about how `claude-sonnet-5-6` was evaluated for safety or what was decided about deploying it.